Each time a freelance mobile developer launches the process that lets his browser reach Claude Code on his Mac, a session already exists before he asks for one. He is tempted to suppress it.

That is the default for Remote Control server mode in Claude Code. `claude remote-control` pre-creates one session in the current directory (`--create-session-in-dir`), giving him somewhere to type immediately. In `worktree` spawn mode, this session stays in the current directory while on-demand sessions get isolated git worktrees.

To start with no session, he runs:

```bash
claude remote-control --no-create-session-in-dir
```

This has a cost. With that flag, Claude Code archives the server's sessions when he stops it, so there is nothing to resume afterward. If he expects to bring work back later, the default suits him better. Remote Control needs a Pro, Max, Ultra, Team, or Enterprise subscription.